**When to use MCP's OAuth Client Credentials extension**

The OAuth Client Credentials extension for the Model Context Protocol (MCP) suits four kinds of workload:

- Background services that call MCP tools on a schedule or in response to events, without a user present.
- CI/CD pipelines that invoke MCP servers in automated build, test or deployment workflows.
- Server-to-server integrations between two backend systems with no end user involved.
- Daemon processes or long-running workers that need persistent access to MCP resources.

An integration with a human user who should explicitly authorize access uses the standard MCP authorization flow instead.